`session.status_terminated` is the Claude Managed Agents webhook type for a session that has ended. It fires on completion and it fires on error, so it is not an error-only signal. A handler that raised a failure alert on every delivery of this type would also alert on sessions that finished normally. Webhook payloads are thin, holding the event type and resource IDs, so the handler fetches the session named by `data.session_id` to see its current state.